Which tools a plugin developer makes available is outside Anthropic's control, and Anthropic cannot verify that those tools will work as intended or that they will stay unchanged. For that reason, people adding plugins to Claude are told to use only ones from developers they trust. This caution is printed on the Claude marketplace listing for Mermaid Chart, a plugin for validating and rendering Mermaid diagrams.